**`subject_prefix` takes the full Client ID, with no `*`**

`subject_prefix` pins an Anthropic federation rule to a single Okta service app when its value is that app's complete Client ID and nothing follows it. A trailing `*` must not be added. The Client ID is the right value because Okta puts it in the `sub` claim of access tokens issued to a service app through the `client_credentials` grant. In a Workload Identity Federation rule for the Claude API, it appears like this:

```json
"match": {
  "subject_prefix": "0oa1b2c3d4e5f6g7h8i9",
  "audience": "https://api.anthropic.com"
}
```